# Choosing the response to a Zoom webhook request

The webhook endpoint shown in the Zoom plugin's "Meeting Details with Event Subscription" use case (a partner-built plugin in anthropics/knowledge-work-plugins) gives one of a few replies, depending on what arrives. The questions below follow the order in which the endpoint asks them.

**Is the event `endpoint.url_validation`?** This is Zoom's URL validation challenge, required for new subscriptions. The reply is JSON with two fields. `plainToken` repeats `req.body.payload.plainToken`, and `encryptedToken` is the HMAC-SHA256 hex digest of that token, keyed with the webhook secret.

**Does the signature fail to match?** When the `x-zm-signature` header differs from the value the server computes, the failure is logged and the reply is HTTP 401 with the body "Invalid signature".

**Is it one of the four meeting events?** The endpoint takes `event` and `payload` from the body and converts the meeting ID with `String(payload.object.id)`. For `meeting.started`, `meeting.ended`, `meeting.participant_joined` or `meeting.participant_left`, it runs the matching handler and replies 200.

**Is it some other event?** The default branch logs the event as unhandled, and the reply is still 200.

**Did a handler throw an error?** The reply is 200 here too. The example's stated reason is to prevent Zoom from retrying, and the error is logged for investigation:

```javascript
} catch (error) {
  console.error(`Error handling ${event}:`, error);
  // Return 200 to prevent Zoom from retrying
  // Log error for investigation
  res.status(200).send();
}
```

A bad signature and a handler failure are therefore treated differently: the first gets an error status, and the second is acknowledged to Zoom and recorded in the log.